The `match` block of an Anthropic federation rule lists what a Microsoft Entra token must contain to be exchanged for a Claude API access token. For an Azure managed identity it checks `oid` (the identity's object ID) and `tid` (the tenant ID). With v2.0 tokens, `audience` is the client ID of the audience app registration, the `<APP_ID>` GUID. Copy the exact `aud` value from a decoded token.

```json
{
  "match": {
    "audience": "<APP_ID>",
    "claims": {
      "oid": "9f8e7d6c-1a2b-3c4d-5e6f-...",
      "tid": "<TENANT_ID>"
    }
  }
}
```